# How We Claude Code: an overview of the workshop

"How We Claude Code" is one of the workshops in Anthropic's GitHub repository anthropics/cwc-workshops, which collects materials from Anthropic-run Code with Claude workshops. Its files are in the folder `how-we-claude-code/`. The workshop is labeled a sample: it is not maintained, and it does not accept contributions.

Its subject is an AI-assisted product development workflow, presented as a walkthrough in three phases. The path begins with an open-ended idea and turns it into a written spec, meaning a document that describes the product to be built. From the spec it moves to a set of design explorations, and it ends with a runnable React app whose components are verifiable at runtime.

The first phase, in the folder `phase-1-exploration/`, covers the step from idea to spec. It is a brainstorm driven by an interview, and its output is a product spec for a bill-splitting app that is link-based and needs no account.

Readers who open that folder will find a prompt. Phases 1 and 2 both ship as prompts only, with a file named `PROMPT.MD` in each folder. Users run these prompts themselves to reproduce the spec and the design explorations. Phase 3 is different, because it is the fully built artifact. Someone studying the workshop therefore generates the results of the first two phases and receives the third already built.